A chat message sent from a Windows app built on the Zoom Meeting SDK is described by its text, its recipient, its type and, for replies, its thread. The Windows chat example in the partner-built Zoom plugin, kept in Anthropic's knowledge-work-plugins repository on GitHub, maps each of these to a method. Text goes in through `SetContent(const zchar_t*)`. The recipient is a number given to `SetReceiver(unsigned int)`, where 0 addresses everyone. All, individual or waiting-room delivery is chosen with `SetMessageType(SDKChatMessageType)`, and a reply's thread is named with `SetThreadId(const zchar_t*)`. All four belong to the message builder, `IChatMsgInfoBuilder`.

```cpp
builder->SetContent(message);
builder->SetReceiver(userId);  // Specific user ID
builder->SetMessageType(SDKChatMessageType_To_Individual);
```